**Q: I assumed web fetch was basically a headless browser that Claude controls. Can it click through a web app?**

It isn't a browser. Claude's web fetch tool retrieves content from a URL, and it currently does not support websites that are dynamically rendered with JavaScript.

When a page needs a real browser, whether for JavaScript rendering, clicking or filling forms, consider the browser use tool. The division of labor changes with it. Web fetch is a server tool, so the API does the retrieval for you. Browser use is a client tool: your application drives the browser and returns page text or screenshots to Claude as tool results.